The command-line tool at a translation agency has a hand-typed table of workspace IDs that goes stale whenever a client is added. Its maintainer wants the tool to fetch the workspaces from Claude Platform on AWS, let the user choose one, and then show that workspace's details.

Two read actions in the `aws-external-anthropic` IAM namespace cover this:

```text
ListWorkspaces  GET /v1/organizations/workspaces
GetWorkspace    GET /v1/organizations/workspaces/{id}
```

`ListWorkspaces` fills the picker, and `GetWorkspace` reads the single workspace that the user selects. Scope matters for the first one. `ListWorkspaces` is account-scoped, so a statement whose `Resource` is a workspace ARN does not grant it, and the maintainer writes `Resource: "*"` instead. The tool only reads, so its role can go without the write actions `CreateWorkspace`, `UpdateWorkspace`, and `ArchiveWorkspace`.